**If I switch from Claude Opus 4.6 to a newer model, does the cache-hit discount stay the same?**

It depends on which model you switch to, because Claude's prompt cache reads are priced as a percentage of base input price and that percentage varies:

- 2.5% on Claude Fable 5.2, Claude Mythos 5.2, Claude Fable 5.1, and Claude Mythos 5.1
- 5% on Claude Opus 5.6, Claude Opus 5.5, Claude Sonnet 5.6, and Claude Sonnet 5.5
- 10% on other models, such as Claude Opus 4.6

Apply the percentage to the model's own input price. Claude Opus 4.6 at $5 per million input tokens reads from cache at $0.50. Claude Opus 5.6 at $4 works out to $0.20 per million, and Claude Fable 5.2 at $8 also works out to $0.20.